The Informatica Catalog Discovery MCP server, listed as a plugin in the Claude marketplace, provides two tools. One is named `get_asset_details` and the other is named `search_assets`. The server that supplies them is meant for AI agents that discover and explore enterprise data assets in Cloud Data Governance and Catalog (CDGC).

```
get_asset_details
search_assets
```